# Tools, MCP servers, skills or subagents: picking the field in Claude Managed Agents

Four optional fields of `agents.create()` extend what a Claude Managed Agents agent can do. The need determines the field.

**If the agent should use ready-made tools,** add the pre-built Claude Agent tools to `tools` with the type `agent_toolset_20260401`.

**If the action has to be carried out by your own application,** define a custom client-side tool, which also goes in `tools`.

**If the capability lives in a third-party service such as GitHub or Asana,** two fields are involved. The connection is declared in `mcp_servers`, which allows up to 20 servers and requires that no two share a name. MCP tools are the third kind of entry in `tools`, with the type `mcp_toolset`. Pre-built, MCP and custom entries together may number 256 at most.

**If the agent needs guidance on how your team does a kind of work,** use `skills`. A skill is customized best-practices context delivered through progressive disclosure, and an agent can carry as many as 500.

**If the work should be handed to other agents,** use `multiagent`. Its shape is:

```
{
  type: "multiagent_20261001",
  subagents: {type: "enabled", predefined_agents: [...]},
  workflows: {type: "enabled"}
}
```

The `predefined_agents` list under `subagents` is the roster of agents that this agent may delegate to. The `workflows` part governs dynamic workflows. They are on unless you disable them, and workflow runs call for an accompanying line in the system prompt.

These fields combine freely on one agent. A release assistant could use the pre-built toolset, a GitHub MCP server, a skill describing changelog conventions, and a roster containing a reviewer agent.